**Q: My imports still say `github.com/anthropics/anthropic-sdk-go` with nothing after it, and I assumed that path would get me Claude API version `2026-10-21`. What am I missing?**

You are missing the `/v2` suffix. Version 2.0.0 of the Anthropic Go SDK is the first to use API version `2026-10-21`, and its module path is `github.com/anthropics/anthropic-sdk-go/v2`. The SDK's requests use the API version that was current when its major version was released, so reaching `2026-10-21` means upgrading to that major version. Install it, which requires Go 1.25+:

```bash
go get github.com/anthropics/anthropic-sdk-go/v2
```

Then update the imports, subpackages included:

```go
import (
	"github.com/anthropics/anthropic-sdk-go/v2"
	"github.com/anthropics/anthropic-sdk-go/v2/option"
)
```